Every member of a deal team has added to a shared document, and the list for the target's management now runs to 45 questions. The associate chairing the session has to decide how far to cut.

The `dd-meeting-prep` skill, part of the private-equity plugin in Anthropic's anthropics/financial-services repository, gives a ceiling and a reason: "Keep the question list to 15-20 max — you won't get through more in a 60-90 min session".

So the associate needs to remove at least 25 questions. The skill's prep document format gives him a basis for choosing. It asks for the top 3 things to learn from the meeting, a question list that is prioritized and grouped by topic, and stars on the must-asks. It also has a part for follow-up items to request after the meeting.